Ask Claude activity leaves a limited record in the Claude for Government service. The service records who asked, when, which kinds of data Claude read, and counts such as tokens used. It doesn't log or keep the questions, the answers, or the data that Claude read. What Anthropic keeps from model requests is a separate matter, described under data storage and retention for Claude for Government.